**Customizing a plugin skill in Claude Cowork**

A plugin skill in Claude Cowork, such as `/recruiting-pipeline` from the Human Resources plugin, is a starting point. You can customize it with your own practices and expertise, or save what you've done in a task as a skill of your own. After a few minutes of conversation, it runs with your standards from then on. This prompt covers either option:

```
Make what we've done in this task so far into a skill, or edit the /recruiting-pipeline skill with my feedback.
```